A DevOps engineer is reviewing a colleague's pull request that upgrades the library behind their Zoom app. Versions are pinned, the docs were compared and the event handlers were checked, so he asks whether anything remains before approval. Two items do, according to the safe upgrade checklist in the rivet-sdk skill of the Zoom plugin, a partner-built Claude plugin in anthropics/knowledge-work-plugins. The checklist covers upgrades of Rivet, the `@zoom/rivet` package, and it ends with two revalidation steps.

One is to revalidate the OAuth install/callback flow and token persistence. The other is to revalidate the per-module port and the `/zoom/events` mapping. The skill lists related compatibility risks: module and auth behavior can drift across versions, and receiver behavior can change in Node runtime or Lambda environments. He asks his colleague to retest installation, the callback, stored tokens, each module's port and the `/zoom/events` mapping.